The spend approval request in `/claude-api latency-optimize` asks the user to authorize billed Claude API runs that measure proposed changes. Its position is fixed. It follows the user's answers to the restriction questions, its price is worked out from those answers, and it ends the turn. Order matters because the restriction questions arrive through an `AskUserQuestion` call, and a spend request printed ahead of that call never gets a reply.